**Four cost-cutting proposals for thinking, evaluated**

A team running a help-desk assistant on the Claude Messages API finds that routine requests cost more than they should. Thinking, the reasoning Claude performs ahead of its answer, is part of that bill. Four ideas are on the table.

*Proposal A: stop requesting summaries.* Rejected. The assistant sets `"display": "summarized"` in the `thinking` object, and removing it would change nothing on the invoice. A request costs the same with the summary or without it. Every bit of thinking is billed as output tokens, visible or hidden.

*Proposal B: cap thinking at a fixed number of tokens.* Rejected. A fixed token budget is the mechanism known as extended thinking. It belongs to earlier models and is deprecated.

*Proposal C: switch thinking off.* Deferred. Only a few models allow it, through `thinking: {"type": "disabled"}` where that value is accepted. Even where the option exists, lowering effort is the better first step.

*Proposal D: lower effort.* Accepted. Effort governs how readily Claude starts thinking and how deeply it goes. Turning it down is the intended response when routine requests are too expensive or too slow, which is the complaint here.

Two follow-ups were attached to the decision. If answers to difficult tickets become shallow after the change, effort goes back up, since shallow answers are the signal for raising it. And when a single turn is unusually hard or unusually simple, the team will steer thinking from the prompt for that turn and leave the effort setting as it is.